"Update the Claude app" and "Update Android System WebView" are two notices that a Claude-made home screen widget can show in Claude for Android. The fix for each is to update the named app in Google Play. These widgets, in beta on the Pro, Max, and Ultra plans, need the latest version of the Claude app on Android 12 or later, plus Android System WebView 140 or later.